**Our Claude API agent has tools that create tickets and update database rows. If I replay one of its requests twice to see whether prompt caching kicks in, can anything go wrong?**

Yes, two things. What you describe is a cache probe: a script that sends one representative request twice, byte-identical, and checks `cache_read_input_tokens` on the second response. First, those are real API calls, so they spend real tokens, and the run should be approved like any other paid call. Second, the probe may execute the project's tools. Yours mutate state, so a run against production could open tickets or alter rows. Whenever the request's tools change something, point the probe at a scratch environment, such as a test ticket queue and a disposable database.